A print designer building her portfolio site with Claude Code attaches two assets: a large poster saved for the print shop and an animated banner. Both fail with `Unable to resize image`, each for its own reason.

The poster is a CMYK JPEG, meaning it uses a print color mode. Claude Code cannot decode a CMYK JPEG, so when one is over the pixel limit (`2000x2000px` in her message, though the figure can differ) it can't be shrunk and can't be sent. She re-saves it as an RGB PNG or JPEG and tries again.

The banner is an animated WebP, also over the pixel limit, whose first frame Claude Code cannot decode. For this file she saves the first frame as a PNG or JPEG and attaches that still image instead.